A wedding photographer does her editing on a Mac, and most of her clients reach her by text. She wonders whether Claude could work with those conversations directly, so she would not have to paste them in by hand.

The Claude marketplace on claude.com lists an extension called Read and Send iMessages that covers this. It lets Claude interact with the macOS iMessage app, so Claude can send messages, read them and manage them through Apple's Messages app. To get it, she opens the listing at https://claude.com/marketplace/plugins/read-and-send-imessages and selects "Add to Claude", which opens in a new tab. The extension works through macOS automation features, and before it reaches Messages or Contacts, macOS security prompts will ask for her explicit permission.